**Docker Compose and Kubernetes side by side: memory and the event read limit in self-hosted Claude Managed Agents**

Both deployment styles of self-hosted Claude Managed Agents cap how many bytes of one thread's events the server loads into memory. The cap is `limits.max_event_read_bytes` (`CMA_LIMITS__MAX_EVENT_READ_BYTES`), and a turn that reads a thread larger than the cap ends its session. At the default of `0`, the server derives the cap from the container's memory limit and reports the result on the `event read limit` line of the startup log.

| Memory limit | Event read limit |
| --- | --- |
| None (Compose default for `cma-server`) | 512 MiB |
| 6 GiB (Helm chart default) | 1 GiB |
| 10 GiB | 2 GiB |

In either deployment, longer sessions call for more container memory. Increasing only the setting can run the server out of memory.

**Where the change goes.** On Compose, add a memory limit of 6 GiB or more to the `cma-server` service in `docker-compose.yml`. On Kubernetes, increase the server Helm chart's `server.resources.limits.memory`, and increase `server.goMemLimit` as well if you have set it.

**How it takes effect.** On Compose, let sessions go idle and let their sandboxes stop first, which protects running work and unsaved memories. Open a terminal with no `ANTHROPIC_`, `CMA_`, `SSL_CERT_`, or proxy variables, reuse the `COMPOSE_FILE` value or `-f` options that started the stack, and run:

```bash
docker compose up -d --force-recreate cma-server
docker compose ps cma-server
```

The second command should report `healthy`. On Kubernetes, apply the change with `helm upgrade` from the installed release's archive, passing every values file and `--set` value now in use, then restart the servers and check the rollout status.